An events agency's tool asks Claude to build sponsor slide decks. Its developer wrote a regular expression that scans Claude's reply text for something resembling a file identifier, and it keeps coming up empty.

The identifiers are in structured blocks. When Agent Skills (folders of instructions and scripts that run through the code execution tool in the Claude Messages API) create files, each `file_id` sits inside a code-execution tool result block. In the Anthropic Python SDK the path has three levels. The outer item in `response.content` has type `bash_code_execution_tool_result`, its `content` has type `bash_code_execution_result`, and that object's own `content` lists `bash_code_execution_output` blocks, each carrying a `file_id`.

```python
def extract_file_ids(response):
    file_ids = []
    for item in response.content:
        if item.type == "bash_code_execution_tool_result":
            content_item = item.content
            if content_item.type == "bash_code_execution_result":
                for file in content_item.content:
                    file_ids.append(file.file_id)
    return file_ids
```

The returned IDs are what the Files API needs to download each deck.